One list controls two kinds of traffic when a Claude Managed Agents environment denies network access by default. It determines which hosts the sandbox may contact, and it determines which hosts the agent's web tools may draw on, although `web_search` and `web_fetch` run on Anthropic's servers. Adding `news.example.com` so that the agent can fetch articles therefore lets the sandbox reach `news.example.com` as well. That list is `allowed_hosts`, under `"type": "limited"` networking.